**Q: What does a complete `server.json` look like for a TypeScript MCP server that ships on npm?**

For the MCP Registry (in preview), an npm-packaged weather server is described like this:

```json
{
  "$schema": "https://static.modelcontextprotocol.io/schemas/2025-12-11/server.schema.json",
  "name": "io.github.my-username/weather",
  "description": "An MCP server for weather information.",
  "repository": {
    "url": "https://github.com/my-username/mcp-weather-server",
    "source": "github"
  },
  "version": "1.0.1",
  "packages": [
    {
      "registryType": "npm",
      "identifier": "@my-username/mcp-weather-server",
      "version": "1.0.1",
      "transport": {
        "type": "stdio"
      }
    }
  ]
}
```

At the top level sit `$schema`, the Registry `name`, a `description` of at most 100 characters, the `repository` with its `url` and `source`, and the `version`. The `packages` entry points at the npm artifact: `registryType` is `npm`, `identifier` is the npm package name, and `transport` is `stdio` here. Running `mcp-publisher init` generates a template in this shape.